A community theater's props tracker throws a validation error before any request leaves the machine. Its Java developer had stubbed out an empty `Prop` class, meaning to fill it in later, and referenced it from the class that Claude should return.

In the Claude Java SDK, structured outputs constrain Claude's JSON to a schema derived from a class, and `outputConfig(Class<T>)` validates that schema locally. Every class must contribute at least one property. Validation fails when no field or getter can produce one, for example when:

- the class has no fields or getter methods
- `@JsonIgnore` is on every `public` member
- none of the non-`public` members has `@JsonProperty`
- a field is a `Map`, which produces an empty `"properties"` field

The stub matches the first case, and adding a `public` field resolves it:

```java
static class Prop {
    public String name;
}

static class PropList {
    public List<Prop> props;
}
```